`default_config` and `configs` are the two configuration fields of the `agent_toolset_20260401` entry in a Claude Managed Agents agent's `tools` array. The first is an object holding the default `enabled` and `permission_policy` values. The second is an array in which each item picks out one tool by `name` and sets it individually. In this TypeScript entry the default is enabled, while `web_fetch` is off.

```typescript
{
  type: "agent_toolset_20260401",
  default_config: { enabled: true, permission_policy: { type: "auto" } },
  configs: [{ name: "web_fetch", enabled: false }],
}
```